**Q: My notes on Claude Platform say "Messages API = ZDR, no strings attached." Can I leave that as written?**

Change it, because it drops a condition. Zero data retention (ZDR) eligibility covers standard Messages API calls that generate Claude responses, such as this request with the Python SDK:

```python
import anthropic

message = anthropic.Anthropic().messages.create(
    model="claude-opus-5-6",
    max_tokens=1024,
    messages=[{"role": "user", "content": "Summarize the rules of chess."}],
)
print(message)
```

The eligibility has an exception attached: restrictions apply to a group of models called Covered Models. A more accurate note would read: "Messages API (`/v1/messages`): standard calls are ZDR eligible; restrictions apply to Covered Models." Check whether the model you call is a Covered Model before treating a request as unrestricted.